`tool_result` blocks sent in reply to a mixed `tool_use` response, one containing client tool calls plus a server tool that hasn't run, become part of Claude's unfinished turn. The Claude Messages API then executes the waiting server tool and carries on. If Claude called that server tool directly, its result block opens the next response's `content`. For web search, that block is `web_search_tool_result`.